**Q: We search Claude's replies for phrases like "I can't help with that" to catch declined requests. Is there something sturdier?**

There is a dedicated signal. When Claude declines to respond, the Messages API response has `stop_reason: "refusal"`, so you can test a field rather than match wording. In the Anthropic Python SDK:

```python
if response.stop_reason == "refusal":
    print(response.stop_details)
```

Handling takes two steps. Read `stop_details`, a top-level response field that sits beside `stop_reason`, and then retry on a fallback model.

If the request has Resumable Messages (beta) enabled, `refusal` is one of the stop reasons that must be handled with the Resumable Messages procedure rather than the standard steps.